**Log message: `refusing to start: this pod can still reach`**

Finding `refusing to start: this pod can still reach` and an address in the `worker` container's log means that a self-hosted Claude Managed Agents sandbox on Kubernetes connected to something it should have been cut off from, and so did not start. The message can appear whichever egress mode is configured, because sandboxes always try cloud metadata services and the cluster's API Service. These connection tests are the sandbox's startup checks.